Priya is refactoring a billing module and keeps opening a second window to check which files the assistant has touched. She would like to see the edits next to the chat, and to wipe the screen when it gets crowded.

Claude Code 2.1.260 added a diff panel for this. In fullscreen mode it opens beside the conversation and shows her uncommitted changes as Claude edits. One command turns it on and off:

```
/diff
```

The same release changed what `ctrl+l` / `cmd+k` does in fullscreen mode. The shortcut clears the transcript view the way a terminal `clear` does. The earlier messages are not gone: Priya can scroll up to see them again.